Lokalise, a localization platform, found that Claude 3.5 Sonnet delivered more natural and context-aware outputs, which led to higher acceptance rates and less post-editing effort for translators. Etgar Bonar, CMO at Lokalise, put it this way: “When we tested Claude 3.5 Sonnet, the results were clear—it was the most accurate model we’d evaluated, particularly for handling nuanced content and maintaining proper context for several language pairs.”